After a GitHub repository is added to a Claude project, two needs come up: the code in the repository moves ahead, or the set of files that Claude should look at changes. Each has its own control in Claude's GitHub integration. To have Claude work from the latest version of the codebase, use the "Sync" icon. To change the files and folders that Claude analyzes, use the "Configure files" icon.